**The Claude Desktop export zip file isn't encrypted**

The export zip file that Claude Desktop creates for moving data between computers in Claude for Government has no encryption. Anyone who has the file can read it. That includes any passwords or keys written in your data, for example in a chat, in a file, or in the arguments of a local MCP server. Keep the file private, and delete every copy when you no longer need it.